`{"type": "between_tools"}` is the `thinking` value that Claude Sonnet 5.5 requires in place of `{"type": "disabled"}`, which the Claude API rejects on this model with a 400. With it set, Claude Sonnet 5.5 does not think before responding. The short updates that it writes between tool calls are still returned as thinking blocks, so the response can contain such blocks. A developer can also leave thinking on and choose a lower effort.

```json
{
  "model": "claude-sonnet-5-5",
  "thinking": {"type": "between_tools"}
}
```